**I put `allowClaudeInChromeWithManagedMcp: true` in our server-managed settings, where all our other Claude Code policy lives, and Chrome is still blocked. Is it a sync delay?**

Waiting won't fix it, because Claude Code doesn't read that key from server-managed settings. `allowClaudeInChromeWithManagedMcp` lets Claude in Chrome run alongside the servers deployed in `managed-mcp.json`, and it is read only from sources on the device: an MDM-deployed plist, an HKLM registry key, or a system `managed-settings.json` file. This holds even when server-managed settings deliver the rest of your policy.

Put the key in whichever of those three sources Claude Code selects on that machine. Also confirm the client is v2.1.282 or later and that no `deniedMcpServers` entry matches `claude-in-chrome`, since such an entry still blocks it.